Number lines, tape diagrams, arrays, area models, coordinate planes, and fraction models are all examples of visual scaffolds, the supporting diagrams used in math teaching. A teacher may want these, or may be planning a lesson, building a worksheet, or writing practice problems. The Claude marketplace has a plugin whose listing claims usefulness for each of those tasks: Coteach, which creates K-12 math diagrams in Claude.